**`github_repository` in a self-hosted sandbox**

`github_repository` is a Claude Managed Agents (beta) session resource that works in cloud environments, where Anthropic manages repository mounting. It is not available in a self-hosted sandbox, the option where tools and code run on your infrastructure. There, you are responsible for mounting your own GitHub repository. A second cloud environment feature, repository skill discovery, is also missing from self-hosted sandboxes.